# Pull request description: move the help-center writer to Claude Sonnet 5

**Summary.** The help-center writer drafts long support articles through the Claude API. This change switches it to Claude Sonnet 5 and adjusts both the request and the system prompt.

**Request change.** The sampling fields are deleted. Claude Sonnet 5 answers with a 400 error when a request sets `temperature`, `top_p` or `top_k`. The restriction is new for Sonnet-class models, which explains why our request builder still carried two of these fields.

```diff
- "temperature": 0.8,
- "top_k": 40
```

We had used `temperature` to keep articles from sounding alike. That job now belongs to instructions in the system prompt, which is where tone and variety are steered on Claude Sonnet 5.

**Voice change.** Our help center speaks in a friendly, conversational way, so the system prompt gains this line:

```text
Use a warm, collaborative tone. Acknowledge the user's framing before answering.
```

**Scope change.** The old prompt described how to format the "Overview" part and left the remaining parts unmentioned. Claude Sonnet 5 takes prompts literally, more so at lower effort levels (effort is the parameter that trades intelligence against token spend), and it will not quietly carry a rule from one part of an article over to the others. The prompt now names the reach of the rule:

```text
Apply this formatting to every section, not just the first one.
```

**Request to reviewers.** Please read several generated articles in full before approving. Long-form prose style might shift with any new model, and our remaining style instructions were tuned on an earlier one. Each of them should be judged again against what Claude Sonnet 5 writes as its baseline.